Claude for Financial Advisors is a suite from Anthropic made up of connectors and workflow skills. The connectors let Claude access the custodians, asset managers and wealth technology providers that advisors use, and the skills apply that information to research, prep and documentation tasks. Anthropic's article announcing the suite was originally published on September 14, 2026, and it stated that the advisor plugin was available that day. The article was updated afterward to include additional connectors from Anthropic partners.